**Does my Agent Skill upload still need a wrapper folder named after the Skill? I remember that being mandatory.**

It is mandatory only under the beta. With the `skills-2025-10-02` header, the Claude Skills API requires the uploaded files to sit inside a top-level directory whose name matches the Skill's `name`.

The Skills API no longer needs that header, and without it `SKILL.md`, the file that carries the Skill's `name` and `description`, may sit directly at the root of the upload. Root placement is permitted, not required, so you don't need to flatten an existing bundle. Whether `SKILL.md` is at the root or inside the named directory, the stored paths come out the same.